**Quick reference please: how is each attachment `kind` drawn in the full hillclimb viewer?**

The full `/claude-api hillclimb` report viewer displays six kinds in place:

| `kind` | Display |
|---|---|
| `image` | inline |
| `svg` | inline |
| `html` | sandboxed scrollable iframe |
| `pdf` | the browser's native viewer |
| `json` | `<pre>` |
| `text` | `<pre>` |

Every one of them comes with a Hide/Show toggle. Any other kind, such as `file` for docx or pptx, appears as a download chip. Size matters too: files under about 2 MB are inlined into `report.html`, and larger ones stay as download links. None of this applies to the lite report, which renders no attachments.